**When Claude Code stopped starting verification and review by itself**

Users who were used to Claude launching its verification or code review skill unprompted saw that end on July 19, 2026, with Claude Code version 2.1.215. After that release the decision to run those two skills belonged to the user. The way to get them was to invoke the slash command directly: `/code-review` for the review skill and `/verify` for the verification skill.